Tomás has two Claude Code instances running on a warehouse inventory app, each in its own Git worktree. The first one has just renamed a function that the second one relies on. Until now he has copied notes between terminals by hand whenever this happened.

Claude Code's parallel sessions, which are full instances working separate tasks, cover this case: Claude can message another session, for example when a change affects that session's work. There is a limit Tomás has to keep in mind. A message carries only the text Claude writes. It does not bring along the conversation history or any files, and each session has its own conversation and context window. The message about the rename therefore has to spell out the old name, the new name and whatever else the receiving session needs.